**Claude Tag API, 409, "covers a host that a read-only credential of the bundle also covers". Fix?**

That's `credential_host_in_use`. One of the hosts in your request's `allowed_hosts` is also covered by a read-only credential in the same Bundle, so the Claude Tag API (beta, Claude Enterprise organizations only) refuses the request with status `409`. The response names the read-only credential in `error.details.credential_id`.

You have two ways out. Drop the overlapping host from your request, or remove the host from the read-only credential in claude.ai. The second option has to happen in claude.ai because the API doesn't update or delete read-only credentials; trying returns `credential_read_only`.